`input_schema` is the Claude Managed Agents (beta) custom tool field that receives a Model Context Protocol (MCP) tool's `inputSchema`; `name` and `description` keep their names. In this Python converter, `cast` hands the schema dictionary to the SDK's typed parameter without altering it, and a missing description is replaced by the tool name.

```python
from typing import Any, cast
from anthropic.types.beta import BetaManagedAgentsCustomToolParams
from mcp import types

def to_custom_tool(tool: types.Tool) -> BetaManagedAgentsCustomToolParams:
    return {
        "type": "custom",
        "name": tool.name,
        "description": tool.description or tool.name,
        "input_schema": cast(Any, tool.inputSchema),
    }
```

No `permission_policy` appears here, so add one per tool.